**Where to tell the Claude Agent SDK to return to an earlier session**

To make an agent add to an earlier conversation or branch off from it, you configure the options of the `query()` call in the Claude Agent SDK. The type holding those options is `Options` in TypeScript and `ClaudeAgentOptions` in Python. Three of its option fields deal with returning to a session (the agent's saved conversation history): continue, resume, and fork. This TypeScript call sets the first of them:

```typescript
query({
  prompt: "Now refactor it to use JWT",
  options: { continue: true }
})
```